**Q: Is `authorization_token` mandatory for every MCP server I attach to a Claude request? One of mine is open and the other uses OAuth.**

It is optional, so only the OAuth server needs it. The MCP connector (beta) in the Claude Messages API supports OAuth Bearer tokens for authenticated Model Context Protocol (MCP) servers through `authorization_token`, a string field on an entry in the `mcp_servers` array. Set it when the server requires it:

```json
{
  "type": "url",
  "url": "https://example-server.modelcontextprotocol.io/sse",
  "name": "example-mcp",
  "authorization_token": "YOUR_TOKEN"
}
```

For the open server, send just the required fields `type`, `url` and `name`. The token sits in the server definition with the other connection details, not in the `mcp_toolset` entry under `tools`.